# Questions and answers: using a design playground

These answers describe the design-playground template, one of the templates of the playground skill in the Playground plugin (GitHub repository anthropics/claude-plugins-official). A playground is a single HTML file in which the user adjusts controls, explores visually, and copies a generated prompt back into Claude.

**Where are the controls, and how are they organized?**
They occupy the left side of the page. The template groups them under Spacing, Color, Typography, Shadow/Border and Interaction.

**What appears on the right?**
The top of that side shows the live component or layout preview, which renders in a mock page or an isolated card. The prompt output and its "Copy Prompt" button come below.

**How is a color chosen?**
The template calls for three sliders: hue, saturation and lightness. A shadow color and an accent color are its examples of such a decision.

**Can the design be checked against different backgrounds?**
Claude is instructed to show the preview on both light and dark backgrounds if relevant, and to include a context toggle.

**Does the prompt output use Tailwind classes or CSS?**
That follows the user's own approach. The template says: "If the user is working in Tailwind, suggest Tailwind classes. If raw CSS, use CSS properties."